On her first day with an inherited Android codebase, a junior engineer needs to find the central object that handles the app's Zoom support features before she can trace anything else. According to the `contact-center/android` skill in the partner-built Zoom plugin for Claude, the SDK manager of the Zoom Contact Center SDK for Android is `ZoomCCInterface`. The skill's summary of the SDK surface names that manager first, ahead of the channel services for chat, video, ZVA and scheduled callback. Searching the project for `ZoomCCInterface` therefore shows her where the code touches the SDK's manager. The name also appears in one of the skill's trigger phrases, "zoomccinterface android".